**If setup fires on every sync, doesn't it call the API every time?**

*Seems like I'd need the setup token forever. Claude Enterprise MCP tunnel stack, Argo CD.*

Half of that is right. Every full Argo CD sync does run the setup component, the part of the stack that stores the certificates in a Secret named after the Application. Two conditions stop it from running: `setup.skip` is `true`, or you use your own server certificate.

The conclusion about the token doesn't follow, though. When you use a setup token, the component stops making API calls once it has had one successful run. Later syncs still run it, and they work without the token.